An operations analyst reading audit events from Claude apps gateway, which handles Claude Code sign-ins, wants to see each developer's own address. The recorded addresses don't look like developer machines, and the gateway sits behind a load balancer on Google Cloud.

The setting to check is `listen.trusted_proxies` in `gateway.yaml`. The gateway honors `X-Forwarded-For` only when the TCP peer is in this list. It then walks the chain past trusted hops to find the developer's IP, which both audit events and per-IP sign-in rate limits use. The list holds the front end's source ranges, plus its own IP address if it is a load balancer or an Ingress.

For an internal Application Load Balancer in front of Cloud Run:

```yaml
trusted_proxies: [169.254.0.0/16, <your-proxy-only-subnet-cidr>, <your-load-balancer-ip>]
```

Cloud Run reached directly needs only `169.254.0.0/16`. A `gce-internal` GKE Ingress needs the proxy-only subnet's CIDR and the Ingress's IP address.